`DumpRequest(true)` and `DumpResponse(true)` are methods on `*anthropic.Error`, the type that the Anthropic Go SDK returns for a non-success status from the Claude API. Converted to strings, their results print the serialized HTTP request and the serialized HTTP response. To reach them, declare a variable of that type and pass its address to `errors.As`. The same variable exposes `RequestID`. For an error status, `err.Error()` already includes the status code and any request ID in its text.

```go
if err != nil {
	var apierr *anthropic.Error
	if errors.As(err, &apierr) {
		println("Request ID:", apierr.RequestID)
		println(string(apierr.DumpRequest(true)))
		println(string(apierr.DumpResponse(true)))
	}
	panic(err.Error())
}
```